`allowed_domains` and `blocked_domains` are the domain filters for the `web_search` and `web_fetch` tools in Claude Managed Agents, set on each tool's `configs` entry inside `agent_toolset_20260401`. Each list holds between 1 and 64 domains. Every domain is 1 to 255 characters long, and a domain may appear only once in a given list. A list that breaks one of these rules produces a 400 `invalid_request_error`. The check runs when an agent is created or updated, and when a session create or update request supplies `tools`.